**I assumed Hookify's conversation-analyzer is a slash command I'd run myself. Is that how it works?**

Not quite: `conversation-analyzer` is an agent included in the Hookify plugin for Claude, and it is separate from the plugin's slash commands. Its job is to analyze conversation transcripts and find behaviors that are worth preventing with hooks. One typical trigger is invoking the `/hookify` command without arguments. Used that way, /hookify analyzes the recent conversation and auto-generates rules from behaviors you have corrected. The commands that Hookify does include are /configure, /help, /hookify and /list, and the rules it produces are markdown files that warn about or block unwanted behaviors.